**Evidence File: Company Examples in Anthropic's AI-Native SDLC Getting-Started Article**

Anthropic's authors support the advice in "The path to an AI-native SDLC: where and how to start" (December 17, 2026) with examples from Stripe, Intercom and Anthropic itself. SDLC stands for software development lifecycle. Each entry records what was reported and which recommendation it illustrates.

**Stripe: 1,370 engineers.** Stripe's Claude Code deployment reached that many engineers through a zero-configuration setup that worked immediately on every developer's machine. It illustrates making setup easy in a first rollout.

**Anthropic: 84% fewer permission prompts.** This figure comes from Anthropic's internal use of Claude Code's sandbox, which limits where shell commands can write and which sites they can reach. Anthropic's engineers also work on remote virtual machines where agents reach only approved destinations. Both support setting limits before agents get more autonomy.

**Claude Code team: output and reverts.** The team aimed for most pull requests (PRs) to merge with at most one person involved, the author included, and no rise in reverts or incidents. Merged PRs to the Claude Code codebase more than doubled from June to September, while the reverted share dropped by more than 40%.

**Intercom: a different pair of metrics.** For speed, Intercom used averaged PRs merged for everyone in R&D. For quality, it used downtime from breaking code changes. Like the Claude Code team's target, this illustrates pairing a speed measure with a quality measure.

**Claude Code team: locating risk.** As "Our PRs doubled every 45 days. Here's how code review kept up" describes, the team ran a classifier to identify risky changes from its description of the product and risks. Claude Approvals, then in beta, can be used for that purpose. The team also began reducing the Claude Code CLI's startup path to isolate risk in smaller components.